Viewing and managing the users of a Zoom sub account is the job of one classic OAuth scope in the list kept by the Zoom plugin of Anthropic's knowledge-work-plugins repository. Its APIs let an app switch a user's account, bulk update features, fetch a user's token or revoke their SSO token. They also change email, password, status and settings, and create, list, get, update or delete users. That scope is named `user:master`.